`slack_channel_id` identifies the Slack channel where usage originated, on rows from `GET /v1/organizations/analytics/cost_report`, the legacy Claude Enterprise cost report (scope `read:analytics`). It is populated only when `slack_channel_id` is in `group_by[]`. Three kinds of usage leave it null: usage outside Slack, some Claude Tag (Claude in Slack) usage that has no channel recorded, and usage recorded before channel attribution was enabled.